Computer use relies on screenshots: Claude captures the computer's screen to understand how to navigate it and the apps it has permission for. As a result, Claude can see any information visible on the screen or in those apps, including personal data, sensitive documents, or private information belonging to the user or others. Files or apps with sensitive information should be closed beforehand. The feature is in beta in Claude Cowork and Claude Code, in Claude Desktop for macOS and Windows, on Pro, Max, and Ultra plans.